A security researcher has written a notebook that touches on several topics and is tempted to tag it with four or five labels, one of them of his own invention. In the Claude Cookbooks repository (anthropics/claude-cookbooks), the `add-registry` command, which adds a notebook to `registry.yaml`, keeps the choice narrower. Claude selects 1-2 categories that best match the notebook's primary focus, drawn from a list of 13:

- Agent Patterns
- Claude Agent SDK
- Cybersecurity
- Evals
- Fine-Tuning
- Multimodal
- Integrations
- Observability
- RAG & Retrieval
- Responses
- Skills
- Thinking
- Tools

The choices go in the entry's `categories` field as a list. If the notebook is mainly about security work, the field could read:

```yaml
  categories:
  - Cybersecurity
```

The researcher's invented label is not on the list, and side topics give way to the notebook's main subject.